The Claude Science desktop app for Windows reports which folder is affected when security software interferes with its local sandbox. Two situations produce the message: the security software holds the sandbox launcher, the component shipped inside the app that starts sandboxed analysis processes, or it quarantines files in an analysis environment. An admin can use the folder named in the error to add an exclusion. The standalone app has closed, and access ended on December 16, 2026 (January 8, 2027 for Enterprise).